A service sends turn one from a staging workspace and turn two from a production workspace, passing the first response's `id` to cache diagnostics on the Claude API. No stored fingerprint can be found for that `id`, so no comparison takes place. The same outcome typically follows when the earlier request omitted the `diagnostics` object or when too much time passed between the requests. Nothing can be inferred about whether the prompt changed. Sending `diagnostics` every turn, with short gaps between turns, addresses those two causes of `previous_message_not_found`.